With grading criteria already uploaded through `client.files.upload(...)` and held in a variable named `rubric`, one Python SDK call sets a Claude Managed Agents (beta) agent to work on a Costco DCF spreadsheet. The call references the criteria by file ID, allows up to five iterations in place of the default 3, and needs no accompanying `user.message`. The event it sends is `user.define_outcome`.

```python
outcome = {
    "type": "user.define_outcome",
    "description": "Build a DCF model for Costco in .xlsx",
    "rubric": {"type": "file", "file_id": rubric.id},
    "max_iterations": 5,
}
client.beta.sessions.events.send(session_id=session.id, events=[outcome])
```